Committed spend and usage credits are drawn on second when an eligible Claude Enterprise organization uses Claude Security (beta) during the promotional period; a promotional balance, held apart from prepaid usage credits, is consumed first. Billing returns to direct token cost in two cases: the balance runs out, or the December 31, 2026 end date passes. The balance in question comes from the Claude Security launch offer.